**One report for a plugin's identity, contents and token cost**

Which version of a Claude Code plugin is loaded, where it came from, what permissions it lists, and how many skills, agents, hooks, MCP servers and LSP servers it contains can all be read from a single report. That report also projects the tokens the plugin adds to every session and breaks the cost down in a rounded table by component. The shell command that produces it is `claude plugin details`, followed by the plugin's name. Treat its token numbers as estimates, since real usage can come out differently.

```bash
claude plugin details formatter
```